**Claude Science's sandbox won't start on an SSH machine**

A machine connected to Claude Science over SSH sometimes can't start Claude Science's sandbox. Analysis code isn't necessarily blocked in that case, because Claude can run it with no sandbox. Whether you get asked depends on where you chat: the question comes up only in chats written in the Claude desktop app, not in the new version of projects, and not in most Team and Enterprise chats. Where the app does ask to run code on that machine without a sandbox, which needs version 19.28495 or later, the button to select is **Allow**.